"RESOLVED, THAT," "BE IT RESOLVED" and a bare "RESOLVED" are three ways of introducing a resolution, and one is not to be swapped for another when drafting minutes. The right choice is whichever appears in the user's seed minutes (the template for the house format), reproduced exactly. That is the rule set for Claude by board-minutes, a skill in the corporate-legal plugin that Anthropic publishes in its claude-for-legal GitHub repository.